Ask for a budget spreadsheet or a formatted Word report in a claude.ai conversation, and there is no zip file to upload and no `skill_id` to specify beforehand. Document creation on claude.ai comes with Anthropic's packaged expertise already active and needing no setup. Those packages, covering PowerPoint, Excel, Word and PDF, are the pre-built Agent Skills.